Six topics make up the first-pass patentability screen that Anthropic's claude-for-legal IP Counsel Plugin (`ip-legal`) applies to an invention disclosure: novelty, obviousness, §101, bar dates, detectability and strategic value. The skill that performs it is invention-intake. A different need arises ahead of a product launch, when an attorney has to know which references to read for freedom to operate (FTO). Flagging those references falls to the plugin's fto-triage skill.